**Leaving run threads out of your cleanup code**

Client code that tidies up session threads in Claude Managed Agents (beta) can skip the threads belonging to a workflow run, the background execution of a program that coordinates many agents. Archiving those threads is the server's job. Should your code try anyway while the run is open, the request fails even if the run is idle, unless the server archived that thread earlier. The failure is a 400 whose `error.details.error_code` is `"workflow_run_open"`, and it calls for no fix beyond dropping the attempt.